`SELF_HOSTED_AGENT_PROXY_HEALTH_ADDR` is an environment variable for the Claude Code self-hosted Agent Proxy (public beta). Set it to `:8081` in the proxy's example unit so that monitoring or probes can reach the proxy's health listener:

```
SELF_HOSTED_AGENT_PROXY_HEALTH_ADDR=:8081
```

Opening the health listener is optional. If you allow port 8081 inbound, allow it only from your monitoring, probes, and load balancer health checks.